Three inquiries land on a quoting coordinator's desk the same morning: a housing nearly identical to one the plant already makes, a part supplied as a 3D STEP file, and a paragraph of written specifications with no drawing. The quoting chain in Anthropic's Claude for Manufacturing plugin treats each differently. For the near-match, it starts from the existing part's model and saves it as a new document, so the original is never touched. For the STEP file, it reads the geometry supplied instead of rebuilding the part. For the written specs with no drawing, it gives a budgetary estimate only, never a firm quote. She starts each one by describing what she needs, for example "quote this RFQ" (request for quotation), and should present the third number to the customer as an estimate.